Your existing Console account is what signs you in when your company uses Claude Platform and wants to apply for Enterprise Frontier Safeguards, a beta program. Anyone setting up a new account should pick **Company or organization**. After sign-in, you choose which organization is applying, then click **Start application** and answer what follows. The address for this Verification Portal form is https://portal.anthropic.com/programs/efs-application.